To stop sessions from sending `DELETE` to `git.example.com` or to an IPv4 address while letting other requests continue, read the method and target from the request line, extract the host, and exit 2 on a match:

```sh
#!/bin/sh
read -r method target _ || exit 1
host=${target#*://}
host=${host%%[:/]*}
case "$host" in
git.example.com) ;;
*[!0-9.]*) exit 0 ;;
esac
if [ "$method" = DELETE ]; then
  echo "deletes are blocked by our proxy rules" >&2
  exit 2
fi
exit 0
```

The script relies on override headers being removed: `X-HTTP-Method*`, `X-Method-Override`, `X-Original-*`, and `X-Rewrite-URL` must be listed in `SELF_HOSTED_AGENT_PROXY_STRIP_HEADERS`. Installed as the executable `request`, it serves as the request hook of the self-hosted Agent Proxy in Claude Code.